**Q: I only log cost when a Claude Agent SDK run succeeds, since a failed run costs nothing. My Python logger is fine, right?**

That logger undercounts. A conversation that fails midway has still consumed tokens up to the point of failure. Both success and error result messages include `usage` and `total_cost_usd`, so read cost from results with an error `subtype` too. The Python SDK types both fields as optional, so check for `None` first:

```python
import asyncio
from claude_agent_sdk import query, ResultMessage

async def main():
    try:
        async for message in query(prompt="Summarize this project"):
            if isinstance(message, ResultMessage) and message.total_cost_usd is not None:
                print(message.total_cost_usd)
    except Exception as error:
        print(f"Call failed: {error}")

asyncio.run(main())
```

A single-shot `query()` raises after yielding an error result, hence the `try`. After a crash or a budget stop, `usage` can report less than the call spent.